**Checking generated Go code for Claude Managed Agents: three tests**

A coding assistant or a colleague hands you Go code that creates a Managed Agents cloud environment through `client.Beta`. Apply these tests before running it.

**Test 1: Is any name a guess?** Go class, method, namespace and field names, and behavior as well, should come from the Go SDK repository or the relevant documentation page. A name inferred from a cURL request body or from another language's SDK is not reliable. Look up every identifier you cannot confirm.

**Test 2: Is a key embedded?** Keys should not be hardcoded. For local development, prefer `anthropic.NewClient()` with no arguments. Accept `anthropic.NewClient(option.WithAPIKey("your-api-key"))` only where a specific key has to be injected.

**Test 3: Does the environment call match the real shape?** Compare it with this complete call for a cloud environment with limited networking:

```go
environment, err := client.Beta.Environments.New(ctx, anthropic.BetaEnvironmentNewParams{
    Name: "my-dev-env",
    Config: anthropic.BetaEnvironmentNewParamsConfigUnion{
        OfCloud: &anthropic.BetaCloudConfigParams{
            Networking: anthropic.BetaCloudConfigParamsNetworkingUnion{
                OfLimited: &anthropic.BetaLimitedNetworkParams{
                    AllowPackageManagers: anthropic.Bool(true),
                    AllowMCPServers:      anthropic.Bool(true),
                },
            },
        },
    },
})
```

Trace the nesting from `Config` to `OfCloud`, then `Networking`, then `OfLimited`. At the innermost level, look for two distinct fields: `AllowPackageManagers` controls package managers and `AllowMCPServers` controls MCP servers. Each value is wrapped in `anthropic.Bool(...)`. Code that merges the two into one switch, or that spells `AllowMCPServers` another way, has failed Test 1 as well.